**Permissions in Claude Code and the design of auto mode**

Claude Code's default permissions are conservative on purpose. Every file write and every bash command asks the developer for approval. Anthropic calls this a safe default, and it also names the cost: a developer can't kick off a large task and walk away, because Claude will request human approval frequently along the way.

Some developers respond by running Claude Code with the `--dangerously-skip-permissions` flag, which bypasses the permission checks. Anthropic warns that skipping permissions can lead to dangerous and destructive outcomes and should not be done outside of isolated environments.

Auto mode, which Anthropic introduced on March 24, 2026 with support for Claude Sonnet 4.6 and Opus 4.6, changes who decides. Claude makes the permission decisions for the user, and safeguards watch each action before it executes. The safeguard Anthropic describes is a classifier that examines every tool call ahead of time. It looks for potentially destructive actions, and Anthropic's examples are mass deleting files, sensitive data exfiltration, and malicious code execution.

The review leads to one of two results. An action that the classifier deems safe proceeds automatically. A risky action is blocked, and the block redirects Claude to take a different approach. The user comes back into the loop in a specific case: if Claude insists on actions that are continually blocked, auto mode eventually triggers a permission prompt so that the person can decide.